A customer support bot has a refund tool whose definition is fixed in the codebase, but the bot shouldn't be offered it until an order is located. The developer plans to paste the full definition into a later system message.

For a tool known at the first Messages API request, Claude Platform's guidance is to declare it in `tools` with `defer_loading: true`, which withholds it from the model. When the order is found, append a `role: "system"` message with this block:

```json
{
  "type": "tool_addition",
  "tool": { "type": "tool_reference", "name": "issue_refund" }
}
```

Defining by value, where the block carries the whole definition, is meant only for tools that are unknown at the first request or that change later. The `inline-tools-2026-09-15` beta header covers both styles on supported models such as `claude-opus-5-6`.